**Consistent, on-brand answers without a rule for every case**

Developers often want a chatbot whose replies are consistent, focused and on-brand, yet they can't write a rule for each scenario a user might raise. Claude on Amazon Bedrock can meet that need when it is told which professional to be, such as an AWS cloud support specialist. It adopts that person's mindset and constraints and replies the way such a person would. The role is assigned in the system prompt, and it takes the place of a list of specific do's and don'ts.